Wrapped around every Claude API call in a genealogy site's record transcriber is a helper that checks the clock, requests a new token and retries. The developer wrote it after moving to short-lived credentials, and it has become the buggiest file in the project.

The helper is unnecessary. Under Workload Identity Federation, where an identity provider's JWT is exchanged for a short-lived Anthropic token, the Anthropic SDK owns the exchange and refresh loop. Application code builds the client with no API key and calls the Claude API as usual. The SDK attaches the token to every request and reruns the exchange before the token expires.

The underlying HTTP token-exchange request, sent to `POST /v1/oauth/token`, is still worth knowing in two cases: debugging, and working in a language that has no SDK support. Its response follows RFC 6749 §5.1.